Closing real vulnerabilities "in minutes, not days" is how one customer described its results with patches from Anthropic's vulnerability scanner. Another quoted customer spoke of generating and securing new code faster "at the scale and speed of DoorDash," with deep vulnerabilities surfaced accurately and findings piped into its workflows for engineers to act on in context. Both statements appeared in Anthropic's announcement of the public beta of Claude Security.